An intern on an infrastructure team is asked to write the shortest Terraform block that lets Anthropic reach the team's private MCP servers. She expects a list of mandatory settings and asks which ones she must fill in.

None are mandatory. The `anthropic_beta_tunnel` resource in the Anthropic Terraform provider manages an MCP tunnel, which gives Anthropic access to MCP servers inside a private network, and it has no required arguments. Its three arguments are all optional: `betas` adds values to the `anthropic-beta` header, `deletion_protection` controls whether Terraform refuses to destroy or replace the tunnel, and `display_name` sets a human-readable name.

A minimal configuration with a name looks like this:

```terraform
resource "anthropic_beta_tunnel" "example_beta_tunnel" {
  display_name = "Internal MCP servers"
}
```

Both `example_beta_tunnel` and "Internal MCP servers" are example values that she can replace with her own.